Every month a finance analyst at a logistics firm asks Claude to summarize shipping costs. He keeps getting summaries that are reasonable but laid out differently from one month to the next, and his manager wants them to match.

What he lacks is a way to hand Claude his preferences. Agent Skills supply exactly that: a skill gives Claude details on how its user wants to create documents, analyze data and automate workflows. Anthropic says the result is "consistent outputs every time."

A skill is a folder containing a SKILL.md file with instructions written in Markdown. The analyst would put his preferred layout and analysis steps into those instructions, and he can add reference files such as a sample report beside them. The same approach covers document creation and workflow automation, the other two uses Anthropic names.